**`COBROWSE_BASE_URL`**

`COBROWSE_BASE_URL` is an optional `.env` key in the Cobrowse SDK environment variables reference of the Zoom plugin for Claude (`partner-built/zoom-plugin` in `anthropics/knowledge-work-plugins`). Its listed use is "Regional/tenant SDK endpoint override", meaning that it replaces the SDK endpoint for a particular region or tenant. Its value comes from the Cobrowse SDK documentation or from the tenant provisioning details. This differs from the two required keys, `ZOOM_SDK_KEY` and `ZOOM_SDK_SECRET`, which are taken from App Credentials in the Zoom Marketplace.